Three IDs, a key and a per-session secret identify and authorize the servicing of one claimed work item in a self-hosted Claude Managed Agents sandbox. Any that the caller omits are looked up as follows:

- Work, environment and session IDs: `ANTHROPIC_WORK_ID`, `ANTHROPIC_ENVIRONMENT_ID`, `ANTHROPIC_SESSION_ID`.
- Key: the `environment_key` held by the worker, then `ANTHROPIC_ENVIRONMENT_KEY`.
- Per-session secret: `ANTHROPIC_WORK_SECRET`.

The Anthropic SDK method that applies these fallbacks is `handle_item()` on `EnvironmentWorker`, also spelled `handleItem()` or `HandleItem()`.